**How do "Quantum Harmonics" and "Recursive Whispers" work?**

Both are example philosophies, or aesthetic movements meant for p5.js code, in Anthropic's `algorithmic-art` skill in the `anthropics/skills` repository. "Quantum Harmonics" initializes particles on a grid, each carrying a phase value that evolves through sine waves. When particles are near one another their phases interfere: constructive interference creates bright nodes, and destructive interference creates voids.

"Recursive Whispers" is built on branching. L-systems or recursive subdivision generate tree-like forms, with each branch slightly randomized but constrained by golden ratios. Line weights diminish with each recursion level.